**Same name, two APIs: how does the tool runner's job differ between the Messages API and Managed Agents?**

The difference is who owns the agentic loop, meaning the repeated cycle of model request, tool call and tool result.

On the Messages API, the Claude SDK's tool runner owns it. The runner executes tools when Claude calls them, handles the request/response cycle, manages conversation state, and provides type safety and validation.

With Claude Managed Agents, ownership moves to the session, which runs the agent loop. The SDK side shrinks to a session tool runner, found in the Python, TypeScript and Go SDKs, whose job is to run your tools for the session's custom tool calls.

Both uses are in beta. The Managed Agents one applies to the Claude API and Claude Platform on AWS.